**Session runtime charges during background MCP calls**

Session runtime keeps being billed in Claude Managed Agents while an MCP server works on a long call in the background. The billing covers the whole time that the job is running, and such a job can last as long as 24 hours. This rule applies to MCP Tasks, which Anthropic made available in beta on December 9, 2026.